Zoom RTMS transcript language IDs are numbers that identify a transcription language. The media-types reference in the partner-built Zoom plugin for Claude lists eight common ones: English is 9, Chinese (Simplified) is 4, Chinese (Traditional) is 5, Japanese is 20, Korean is 21, Spanish is 28, French (France) is 13 and German is 14. They are a subset of the 36 languages that RTMS transcription supports.